To debug failing automations, Ingrid's infrastructure team wants to see the exact arguments Claude Cowork passes to tools. Their log index is open to the whole engineering department and keeps everything indefinitely, since nobody ever changed the defaults.

OpenTelemetry monitoring for Claude Cowork (Team and Enterprise plans) can supply those arguments through content capture, which is turned on with the `otlpContentCapture` device policy for sessions started from Claude Desktop. When capture includes tool details, file paths, command arguments, and other tool inputs are exported in two fields, `tool_input` and `tool_parameters`. Tool parameters may contain sensitive values, so retention and access policies should be planned with those fields in mind. Ingrid decides who can read them and how long they are kept before she deploys the policy.